**A test for what can be published from a session**

Ask whether the output could be written in HTML, CSS, and inline JavaScript. If it could, Claude Code can build it as a page, whether that is a dashboard, a comparison of layouts, or a set of controls to experiment with. The feature is called an artifact, and the test works because an artifact is a web page, viewed on claude.ai. It is offered on Pro, Max, Ultra, Team, and Enterprise plans. Tools that depend on a backend belong on your own infrastructure instead.